A school timetable planner has a helper function that formats URLs and request bodies by hand. It exists for a single Claude API path, one that the Rust library offers no method for, and the developer would like to delete it.

The client in the Anthropic Rust SDK (beta) can call such a path directly. It has HTTP methods, including `get()` and `post()`, meant for endpoints that have no SDK method. Give `post()` the path, attach the JSON with `json_body()`, and await the result:

```rust
let body = json!({ "name": "my-widget" });
let widget: Value = client.post("/v1/widgets").json_body(&body).await?;
```

The path `/v1/widgets` and the body are placeholders for whatever the planner really sends. The response comes back as a `Value`, untyped JSON that the planner reads by field name.